**Expressing "no multiagent block" in Java, Rust, Go and PHP**

Removing an agent's full delegation configuration calls for an explicit null in the update, since the Claude Managed Agents beta keeps any field that a request omits. How the null is written for the `multiagent` field varies by SDK. Java calls `.multiagent(Optional.empty())`, while Rust calls `.multiagent(Nullable::Null)`. PHP sends it through the request options as `requestOptions: ['extraBodyParams' => ['multiagent' => null]]`. Go sets a typed null with `Multiagent: param.NullStruct[anthropic.BetaManagedAgentsMultiagentParamsUnion]()`. All four clear the block as a whole.